**The path of one call through the SDK browser toolset**

Claude acts on a webpage by calling members of the browser toolset, the individual actions such as `navigate`, `screenshot`, and `get_page_text`. The toolset class is in beta in Anthropic's Python and TypeScript SDKs. A driver is a subclass of `BetaAbstractBrowserToolset20260801` that performs those actions, and overriding its `execute` method places your code around each call.

This Python subclass marks the two positions. `MyBrowser` is your existing driver, and `log` and `trim` are your own helpers.

```python
class StagedBrowser(MyBrowser):
    def execute(self, context, name, input):
        call_id = context.tool_use.id if context.tool_use else "-"
        log.info("before %s %s", call_id, name)
        result = super().execute(context, name, input)
        log.info("after %s %s", call_id, name)
        return trim(result) if name == "get_page_text" else result
```

A call to a disabled member never reaches either log line, because the SDK refuses it before any driver code runs.

For an enabled member, the "before" line runs once the URL policy, the file policy, and `confirm` (the approval callback) have had their turn. Code in this position may alter `input`. The SDK doesn't check the altered input again, so those three checks have judged only what Claude originally sent.

The "after" line has the result in hand. Whatever the method returns replaces it, which is how `trim` shortens page text here. The `name` argument tells the hook which member was called. To refuse a call from a hook, raise `ToolError`; TypeScript code throws it.

The override has a side effect. The SDK now counts all members as implemented and offers Claude every one that is on by default, so use `configs` to disable those that `MyBrowser` can't serve.